Months into piloting an early-access Claude feature, the engineers behind a field-service scheduling assistant are weighing a move to Claude Sonnet 5.5 or Claude Opus 5.5. They have held off because they don't know whether the pilot can follow them to those models.

The feature they are piloting is Dreams, which Claude Platform offers as a research preview. On October 1, 2026, Dreams added support for three models: Claude Opus 5.5 (`claude-opus-5-5`), Claude Fable 5.1, and Claude Sonnet 5.5 (`claude-sonnet-5-5`). Both of the team's candidates were on that list, so either one could be used with Dreams from that date.

The added model support did not change the feature's status. Dreams was still labeled a research preview on October 1, 2026, and the team should plan around it as one.